**How to Review and Adjust What Claude Remembers**

Claude's Memory feature works across chat and Cowork in the cloud, and the Claude changelog describes its contents as something the user decides. These steps cover the controls that a user has.

1. **Find out whether memory starts on or off.** People on the Free, Pro, Max, and Ultra plans have memory on by default. On a Team or Enterprise plan, availability depends on what admins have set in Organization settings, and an individual user has to turn memory on, because it begins in the off state.

2. **Open the list of memories.** Go to Settings > Your Claude and look under Topics. This list is complete: everything Claude remembers is shown there.

3. **Edit an item.** Any entry under Topics can be changed.

4. **Delete an item.** Any entry under Topics can also be removed.

5. **Decide about sensitive topics.** Subjects such as health or beliefs are kept out of memory unless the user turns on the setting named "Include sensitive topics in memory". With that setting off, those topics stay out.

One point to keep in mind during a review is that what Claude remembers in chat carries over into Cowork. The feature is meant to spare users from explaining themselves again when a conversation turns into a task.